**Fixed callback port for Okta gateway sign-in**

Okta is an example of an identity provider that needs the redirect's port to match exactly, whereas Claude Desktop on 3P uses a free loopback port for each gateway sign-in by default. Pin the port with the integer `redirectPort` in `inferenceGatewayOidc`, then register `http://127.0.0.1:<port>/callback` at the provider. When `redirectHost` is `localhost`, the URI to register is `http://localhost:<port>/callback`. Entra ID takes any loopback port, so omit the attribute there. `inferenceGatewayOidc` is deprecated in favor of `inferenceIdpOidc` but keeps working.